# Handover note: IAM details for our prompt evaluation tool on Claude Platform on AWS

You are inheriting a tool that tries prompts one at a time and then runs the full set as a message batch. Its routes are each authorized by an AWS IAM action under the `aws-external-anthropic` prefix.

**The workspace.** The tool sends a tagged ID of the form `wrkspc_...` in the `anthropic-workspace-id` header. That same value is the last segment of the workspace ARN, whose IAM resource type is `workspace`:

```text
arn:aws:aws-external-anthropic:{region}:{account-id}:workspace/{workspace-id}
```

Never leave `{region}` empty. It always carries the region that the workspace is bound to.

**Interactive mode.** The model picker calls `GET /v1/models` (`ListModels`) and `GET /v1/models/{id}` (`GetModel`). The size check calls `POST /v1/messages/count_tokens`, which needs `CountTokens`. That action is separate from `CreateInference`, which covers `POST /v1/messages`.

**Batch mode.**

| Button | Route | Action |
| --- | --- | --- |
| Run all | `POST /v1/messages/batches` | `CreateBatchInference` |
| History | `GET /v1/messages/batches` | `ListBatchInferences` |
| Details | `GET /v1/messages/batches/{id}` | `GetBatchInference` |
| Export | `GET /v1/messages/batches/{id}/results` | `GetBatchInference` |
| Abort | `POST /v1/messages/batches/{id}/cancel` | `CancelBatchInference` |
| Discard | `DELETE /v1/messages/batches/{id}` | `DeleteBatchInference` |

Details and Export share one action, so whoever is allowed to view a batch's metadata may also download its results. People who hold the managed policies `AnthropicReadOnlyAccess`, `AnthropicInferenceAccess` or `AnthropicLimitedAccess` have that action through the `Get*` wildcard in each policy.